To keep several replicas serving one environment from polling simultaneously, the self-hosted runner's orchestrator traded its fixed 5-second sleep for one lasting 4 to 6 seconds between polls. A second limit concerned telemetry volume: no more than 100 agent and 100 MCP-resource events per prompt read come from OpenTelemetry `claude_code.at_mention` logging. Both changes belong to Claude Code 2.1.293.